A script that creates a dream and needs its result afterward has to wait, since the job is asynchronous and typically lasts from minutes to a few hours depending on how many transcripts it receives. Dreams are a Claude Managed Agents research preview on the Claude API for curating memory stores. In the Python SDK, the script pauses for ten seconds at a time and refreshes its copy of the resource until the dream leaves its two active states. The refresh call is `client.beta.dreams.retrieve`:

```python
while dream.status in ("pending", "running"):
    time.sleep(10)
    dream = client.beta.dreams.retrieve(dream.id)
    print(f"status={dream.status} input_tokens={dream.usage.input_tokens}")
```